**Q: Anthropic's ten finance agent templates are all front-office research tools, right?**

No, only half of them are. Anthropic's ten pre-built finance agent reference architectures, which are customizable templates for specific financial services workflows, fall into two groups of five. The research and client coverage group contains Pitch builder, Meeting preparer, Earnings reviewer, Model builder, and Market researcher. The finance and operations group contains General ledger reconciler, KYC screener, Month-end closer, Statement auditor, and Valuation reviewer. That second group handles work such as ledger reconciliation, the close checklist, financial statement review, and escalations packaged for compliance review.